**Signing out in Claude Code 2.1.348**

Claude Code 2.1.348 changed what signing out does in two settings. In a container that mounts `.credentials.json`, signing out also signs out the host and erases the host's saved plugin secrets. In VS Code, signing out also turns off Remote Control in open chats. After signing in again, the `/remote-control` command turns it back on.